**Q: My understanding is that a PIA REQUIRED result from the privacy-legal triage skill doesn't strictly have to be finished before launch, and that PROCEED still comes with safeguards. Have I got that right?**

Yes on both counts. In the use-case-triage skill of the privacy-legal plugin (Anthropic's anthropics/claude-for-legal repository), PIA REQUIRED means that a privacy impact assessment is needed "before or alongside deployment", so the wording allows the assessment to run in parallel with the rollout. PROCEED means no PIA is needed, but standard safeguards apply to the activity. These are two of the skill's four classifications; the other two are DPIA MANDATORY and STOP.